# Listing the members of an RBAC Group in the Claude API

The Claude API includes an RBAC Groups API, and one of its endpoints, List RBAC Group Members, answers a single question: who belongs to this group? Only Claude Enterprise organizations can use the RBAC Groups API. The endpoint sits among the beta organization endpoints of the Claude API reference.

## The request

The call is a `GET` to this path:

```
GET /v1/organizations/rbac_groups/{rbac_group_id}/members
```

The path has one variable part. `rbac_group_id` is a string holding the ID of the RBAC Group whose membership you want to see. It is the endpoint's only path parameter, which means a call covers one group at a time. To read the members of three groups, you make requests with three different IDs.

## The response

The JSON object that comes back has three top-level fields:

| Field | Type | Role |
|---|---|---|
| `data` | array of `BetaRBACGroupMember` | The members on this page |
| `has_more` | boolean | Whether further results exist in the requested page direction |
| `next_page` | string or null | The token for requesting the following page |

`BetaRBACGroupMember` is the type name for each item in `data`, and one item stands for one member of the group. The other two fields describe pagination, the splitting of a long list across several responses. A program that only reads `data` from the first response sees one page of members, which may or may not be the whole group.